Nimble, a web data plugin in the Claude marketplace, is used by asking Claude for one of four kinds of task. A user can ask Claude to fetch or scrape a webpage, as in "scrape the product listings from this URL". Other requests are to search the web, to discover URLs on a site ("map all blog post URLs on example.com"), or to build a reusable extractor ("build an agent to extract job listings from LinkedIn").